# Worked Example: Overriding Settings in the Long-Horizon Coding Agent Demo

Suppose a developer is experimenting with Anthropic's archived Long-Horizon Coding Agent Demo (`anthropics/riv2025-long-horizon-coding-agent-demo`, built for AWS re:Invent 2025 and no longer maintained). She has written a build plan for a project named `myapp` (a placeholder) and wants a session of at most two hours.

The demo's variables are set in the `Makefile` or through the environment, and any of them can be overridden on the command line. She first runs `make show-config`, which lists every current value. The defaults are these:

| Variable | Default | Meaning |
|---|---|---|
| `PROJECT_NAME` | `canopy` | Build plan to use |
| `DEFAULT_MODEL` | `us.anthropic.claude-opus-4-6-v1` | Bedrock model ID |
| `SESSION_DURATION_HOURS` | `7.0` | Maximum agent session length |
| `PUSH_INTERVAL_SECONDS` | `300` | How often commits are pushed |
| `SCREENSHOT_INTERVAL_SECONDS` | `300` | How often screenshots are captured |
| `AWS_PROFILE` | `default` | AWS CLI profile |
| `AWS_REGION` | `us-east-1` | AWS region |
| `GITHUB_REPO` | set in `Makefile.local` | Target repo, as owner/repo |

To switch projects alone, she could run `make launch PROJECT_NAME=myapp` or `make launch-local PROJECT_NAME=myapp`. Because she also wants the shorter limit, she passes several overrides together:

```bash
make launch PROJECT_NAME=myapp SESSION_DURATION_HOURS=2.0 DEFAULT_MODEL=us.anthropic.claude-opus-4-6-v1
```

This command replaces `canopy` with `myapp` and lowers the maximum session from 7.0 hours to 2.0. The model ID it names matches the default, so that argument changes nothing unless her configuration sets a different model. The command leaves the push and screenshot intervals alone; at their defaults, both are 300 seconds.